Background subagents in Claude Code changed how they handle permissions in version 2.1.186. Their permission prompts now surface in the main session, where previously the requests were auto-denied. The dialog shows which agent is asking for the permission, and pressing Esc in it denies just that tool.